Priya leads a small data-tooling team and is sorting its Claude Code automation into two piles: things that should always run, and things that should run only when someone asks. She wants to know what belongs in the second pile.

The hook-development reference in the plugin-dev toolkit has a pattern for this, called temporarily active hooks. Such a hook script looks for a flag file, such as `.enable-security-scan`, and exits at once if the file is absent. The reference recommends the pattern for four uses: temporary debugging hooks, feature flags for development, project-specific validation that is opt-in, and performance-intensive checks that should run only when needed.

Priya's slowest validation fits the last use, and a debugging hook written for one stubborn bug fits the first. Whoever creates or removes a flag file must restart Claude Code for hooks to recognize the change.